GLG's listing in the Claude marketplace makes a claim about where the plugin's answers come from. It states that "Every response is grounded in named, verified experts from moderated GLG-hosted conversations". The listing presents the result as primary intelligence, and says this gives users what they need to make faster, more confident decisions. Both the grounding and the benefit are the listing's own assertions about the GLG plugin.